The Privacy and Publicity clause of the Official MCP Registry Terms of Service says that any Model Context Protocol (MCP) server metadata a developer publishes may be made public. That includes personal data such as a GitHub username, a domain name or details from the server description. Others may process this information: subregistries, for example, might add a GitHub repository's star count or run automated security scans on the code. Publishing a server to the Registry, now in preview, means agreeing to such processing and waiving rights that some jurisdictions give to access, rectify, erase, restrict or object to it.